# Questions and answers: `left_click` and its types in the Claude Messages API

**What can `left_click` act on?**
The `left_click` tool in the Claude Messages API's browser toolset accepts two kinds of location. Its input, a `BrowserLeftClickInput`, left-clicks either on an element identified by reference or at a coordinate in the viewport.

**How is a viewport coordinate written in the browser toolset?**
The type for a point in the browser viewport is `BrowserCoordinateTarget`:

```json
{ "type": "coordinate", "x": 40, "y": 75 }
```

This point lies 40 pixels from the viewport's left edge and 75 pixels from its top edge. The unit is viewport pixels, the frame shared with a full-viewport screenshot, and the smallest allowed value for `x` or `y` is 0.

**How can an application tell who invoked a click?**
The tool use block for the call, `BrowserLeftClickToolUseBlock`, has a `caller` field of type `ToolUseCaller`. It distinguishes a call made by the model directly from one made by a server tool on the model's behalf. The blocks for `left_click_drag`, `left_mouse_down`, `left_mouse_up` and `list_tabs` carry the same field.

**Which object holds config overrides for `left_click`?**
That object is `BrowserLeftClickConfig`.

**Do the related browser tools share that config object?**
No, each has its own. Overrides for `left_click_drag` belong to `BrowserLeftClickDragConfig`, those for `left_mouse_down` to `BrowserLeftMouseDownConfig`, those for `left_mouse_up` to `BrowserLeftMouseUpConfig`, and those for `list_tabs` to `BrowserListTabsConfig`.